The Azure subscription for a warehouse company's new shift-planning helper was created this morning, and it is still empty. The developer's checklist says to register it with Anthropic first and add the model afterward, once the paperwork is done.

That order needs to be reversed. To link an Azure subscription in Anthropic's Verification Portal, the site where cloud accounts are connected to an Anthropic organization, a Claude model must already be deployed in Microsoft Foundry in that subscription. The developer therefore deploys a Claude model there first; Microsoft describes how at https://learn.microsoft.com/en-us/azure/foundry/foundry-models/how-to/use-foundry-models-claude. After that, he can enter the subscription ID and the directory (tenant) ID in the portal. This self-service route suits a helper for staff. If the company's own customers used Claude through its product on Foundry, the Anthropic account team would link the Foundry organization instead.